**Retiring a federation issuer we no longer use**

*We registered an issuer for workload identity federation with Anthropic during a trial and want it gone. My usual admin scripts run on an `sk-ant-admin` key. Can I reuse them?*

The credential has to change. Federation issuers, part of workload identity federation (WIF) in the Claude Admin API, are OAuth-only: they need an `org:admin` bearer token, read from `ANTHROPIC_AUTH_TOKEN`, and they reject API keys. Unset `ANTHROPIC_API_KEY` first, since the SDK and CLI prefer the key when both variables are set.

The REST path is `/v1/organizations/federation_issuers`. In the Python SDK, the accessor is dotted rather than underscored: `client.beta.organization.federation.issuers`, with `create`, `list` and `archive`. Use `archive` for the old issuer. The `ant` CLI form is `ant beta:organization:federation:issuers create|list|archive`.